Not every saving on the Claude API comes at the same price in quality. Some changes reduce spend with no drop in output quality, and others exchange cost for intelligence. Because the two behave so differently, the order of applying them matters, with the quality-neutral changes going first and the exchanges going last. The first group is called the free wins, and the second group is called the tradeoffs.